**Q: Hi! I'm skimming the pending changes to that Zoom plugin for Claude, the one in anthropics/knowledge-work-plugins. Setting the file shuffling aside, did anything happen to the docs or the skill descriptions?**

Three such changes appear in the "Unreleased" part of the changelog for the partner-built Zoom plugin, which helps plan, build and debug Zoom integrations. First, Claude-facing installation and connector documentation was added. Second, skill metadata was tightened. Third, maintainer-facing wording in the user-facing docs was reduced. The last two share a single changelog line: "tightened skill metadata and reduced maintainer-facing wording in user-facing docs". That line says the maintainer-facing wording was reduced, which is a weaker claim than saying it was removed entirely. The entries are brief, and they do not name the skills or documentation files that were edited.